grow-pipeline, a skill in Anthropic's Small Business plugin, sets several owner checkpoints in its list-building step. The owner gets one correction pass on the ideal customer profile before the list is built, for example "yes, but not the ones under 10 employees." The owner then approves the finished list before any outreach copy is written. Writing that list into HubSpot needs a separate yes, and the request states the count of contacts and companies. The owner may decline, because the XLSX spreadsheet file is the deliverable.